**Q: I plan to open two WebSocket connections for Zoom events, one as a standby. Both will stay open, correct? And how many subscriptions can my app have?**

They won't both stay open. According to the rate-limits reference in the Zoom plugin, in Anthropic's knowledge-work-plugins repository, WebSocket allows only 1 subscription connection at a time, and a new connection closes the previous one. Your standby would therefore disconnect the first connection.

On the second question, a Zoom application can have a maximum of 10 event subscriptions, with no limit on the number of events per subscription. The event subscription API itself has the Heavy rate limit, Heavy being one of Zoom's endpoint categories alongside Light, Medium and Resource-Intensive.